The expose-localhost skill, part of the Ngrok Agent Skills plugin in the Claude marketplace, exposes a local service to the public internet using ngrok. It starts a tunnel and can optionally add OAuth or a WAF (web application firewall) through ngrok's Traffic Policy. The skill handles HTTP services and also raw TCP, for which its listing names SSH, RDP and databases as examples.